While building an internal admin panel, Hannah starts writing a paging loop out of habit, assuming that a list of a workspace's rate limits will arrive in small chunks. She wonders what page size she must choose.

For the Claude API's List Workspace Rate Limits endpoint (`GET /v1/organizations/workspaces/{workspace_id}/rate_limits`), she doesn't have to choose one. The `limit` query parameter is optional, and when it is omitted, every remaining matching entry is returned in a single page and `next_page`, the cursor for further results, is `null`. One request fills her panel.

If Hannah later wants smaller responses, for example twenty rows per screen, `limit` sets the maximum number of items per page. It ranges from `1` to `1000`, so `limit=20` is valid and `limit=5000` is outside the range. When `limit` truncates the result, she follows `next_page` to fetch the remaining entries.